The self-serve Claude Enterprise plan is bought online at claude.ai/create/enterprise and has a minimum of 20 seats. The sales-assisted Claude Enterprise plan is bought through Anthropic's Sales team and has a minimum of 50 seats. A seat gives one user access to Claude on web, desktop, and mobile, plus Claude Code and Cowork. Seat pricing is identical on the two plans, so the purchase channel and the seat floor change while the per-user fee does not.